A consultant works for a company whose Zoom account has several sub accounts. He is planning automation for their apps and expects the permission meant for sub accounts to bring a long list of operations.

The list has one entry. In the classic OAuth scopes reference that ships with the Zoom plugin for Claude (anthropics/knowledge-work-plugins), the scope `marketplace_app:master` is described as "View and manage sub accounts' marketplace app info". A scope is a named permission, and the reference shows the APIs associated with each. For this scope the only associated API is Create apps.

The consultant can therefore plan on `marketplace_app:master` for creating apps. Deleting an app and updating an app by manifest are listed under `marketplace_app:write` and `marketplace_app:write:admin`, and they do not appear under the master scope despite the word "manage" in its description.